**Decision guide: what to do with `temperature`, `top_p` and `top_k` when upgrading the Claude API version**

API version `2026-10-21` removes the sampling parameters `temperature`, `top_p` and `top_k`. Any Messages or Message Batch request that includes one gets a 400 error, whatever the value. Work through these questions for each request you send.

**Do you omit all three today?** Sampling stays the same. A `2026-10-21` request uses the parameters' defaults, including a `temperature` of 1.0, exactly like a `2023-06-01` request that leaves them out.

**Do you send them at their default values?** Delete them. Defaults are rejected too when sent explicitly, and the defaults apply once the fields are gone.

**Is the model Claude 4.7 or later?** These models already accept only the defaults, so they sample as before.

**Do you send a non-default value to a model that accepts one, such as Claude Sonnet 4.6?** Here you have a real choice. If you lowered `temperature` to get more consistent output, that effect disappears on `2026-10-21`, and no other setting stands in for it. Either stop sending the parameter, or keep that request on `2023-06-01`.

**How does the SDK or CLI affect the choice?** Earlier SDK and CLI versions attached `anthropic-version: 2023-06-01` to every request. The new major versions, such as 2.0.0 of the Python `anthropic` package, 1.0.0 of the TypeScript `@anthropic-ai/sdk` package and 2.0.0 of the `ant` CLI, send `2026-10-21`. Their Amazon Bedrock and Google Cloud clients do the same. The three parameters no longer exist in the SDK types or among the CLI flags.

**Are you on Amazon Bedrock?** There, `2026-10-21` is available only for Claude 4.7 and later models. Calls to a model numbered 4.6 or lower stay on their current API version and SDK version.